No price in a bid comparison should be copied by hand from a supplier's PDF, and no comparison should end up in an email to a supplier. Claude meets the first requirement by having code calculate each figure from the bid records and printing the output, along with a figures block following `shared/computed-figures.md`. It meets the second by keeping the comparison internal and out of every SENDABLE block. Both rules are in step 12, "Compare, in code", of the supplier-quote-request skill in Claude for Manufacturing.